**MongoDB (Self-Managed MCP): An Overview**

MongoDB (Self-Managed MCP) is a plugin in the Claude marketplace, listed at claude.com/marketplace/plugins/mongodb-self-managed-mcp. It reaches a database through a self-managed MongoDB MCP Server, and the user supplies the connection string for the deployment to be reached.

According to the listing, the plugin connects to any MongoDB deployment. Four kinds are named: Community, Enterprise Advanced, a local dev container via Atlas CLI, and Atlas clusters. A developer running a container on a laptop and a team working on an Atlas cluster therefore use the same plugin, each with their own connection string.

The listing gives four purposes for the plugin: exploring data, managing collections, optimizing queries, and generating reliable code with MongoDB best practices.

The plugin has two kinds of parts. The first is a component named MongoDB, marked "Runs on your computer". The second is a set of seven skills, each covering one area of MongoDB work:

1. mongodb-atlas-stream-processing
2. mongodb-connection
3. mongodb-mcp-setup
4. mongodb-natural-language-querying
5. mongodb-query-optimizer
6. mongodb-schema-design
7. mongodb-search-and-ai

Each skill has a description that states what it does, and most descriptions also state when the skill should be used. Taken together, the seven span server setup, client connections, query writing, query tuning, data modelling, search and stream processing. The listing offers the plugin through an "Add to Claude" link.